After a merger, an identity engineer has to serve Claude Desktop settings to staff who sign in through different systems. She needs to know which token field reliably identifies a person in each system and which field shows their team.

Her service is a bootstrap server, the self-hosted HTTPS endpoint that returns each user's configuration, and it authorizes callers by checking token claims against the directory. The claims depend on the identity provider:

| Identity provider | Stable per-user claim | Group/role claim |
| - | - | - |
| Microsoft Entra ID | `oid` (directory object ID) | `roles` (app roles) or `groups` |
| Okta | `uid` or `sub` | `groups` (via a custom claim rule) |
| Generic OIDC | `sub` | provider-specific |

For Okta, she has to add the custom claim rule that supplies `groups`. She avoids authorizing on `email` or `preferred_username` alone, since both are mutable.